**Q: I was told message threads, fallback models, tool swapping and inference hooks all just work with Claude's async tools. True?**

Only partly. On the Claude Messages API, mid-conversation tool changes, meaning adding or withdrawing a tool, are supported with async tools. The other three carry conditions.

Message threads are supported with limits. A thread is short-lived, so a call that runs for minutes can outlive it, and the request carrying the call's late result (one delivered later in the conversation) then returns a 404 error. Server-side fallback to fallback models is also supported only with limits. Inference hooks are available only to Claude Enterprise organizations, so other organizations can't include them in their plans.